Company context, in the partner-built Common Room plugin from the `anthropics/knowledge-work-plugins` repository, is what lets the plugin's skills fit their advice to a particular business. When it is available, the skills tailor their recommendations to the user's product and ICP (ideal customer profile). The tailoring is conditional on that context being present. Details are kept in the plugin's `references/my-company-context.md` file.